`speed: "fast"` is the setting that turned on fast mode, a research preview, for Claude Opus 4.7 once support was added on May 12, 2026. The request also needed the `fast-mode-2026-02-01` beta header and the model ID:

```json
{
  "model": "claude-opus-4-7",
  "speed": "fast"
}
```

These are only the two fields relevant to the feature. Output tokens were generated significantly faster, at premium pricing. Claude Opus 4.6 fast mode set the terms: pricing, rate limits, and waitlist access were the same.